**Decision record: cost settings for our `fallbacks` field**

*Status:* accepted.

*Context.* Our writing assistant uses server-side fallback on the Claude API, a beta feature (header `server-side-fallback-2026-07-01`) that retries a refused request on another model and returns one response. Each attempt is priced at the rates of the model that ran it. We want to know which prices we can face and to bound the length of fallback answers.

*Decision 1: name the models.* We list fallback models explicitly in `fallbacks`. The list shows us beforehand which model prices can apply. The consequence is maintenance, because keeping a named list current is our job, so the list has an assigned owner.

*Decision 2: limit each fallback's output.* Every entry sets `max_tokens`. Either `max_tokens` or `output_config.effort` on an entry limits what that fallback model writes, and because the setting sits on the entry, different fallback models can get different limits.

*Decision 3: standard speed for fallbacks.* An attempt running in fast mode follows Fast mode pricing, and fallback attempts are included in that rule. We set `speed` to `null` on each entry so that it runs at standard speed and standard prices.

*Decision 4: send `fallbacks` on later turns.* With the field kept, sticky routing skips the first model, whose attempt would likely be declined. A skipped attempt is not billed.

*Rejected alternative.* We considered dropping `fallbacks` after the first fallback to simplify follow-up requests. Keeping the field is what lets sticky routing skip the first model, so we left it in.